**Is Linked billing limited to the newest Claude models? We still run `claude-sonnet-4-6`.**

`claude-sonnet-4-6` is supported. Linked billing, in beta on the Claude API, works with these models:

- **Fable:** `claude-fable-5-2`, `claude-fable-5-1`, `claude-fable-5`
- **Mythos:** `claude-mythos-5-2`, `claude-mythos-5-1`, `claude-mythos-5`, `claude-mythos-preview`
- **Opus:** `claude-opus-5-6`, `claude-opus-5-5`, `claude-opus-5`, `claude-opus-4-8`, `claude-opus-4-7`, `claude-opus-4-6`, `claude-opus-4-5-20251101`
- **Sonnet:** `claude-sonnet-5-6`, `claude-sonnet-5-5`, `claude-sonnet-5`, `claude-sonnet-4-6`
- **Haiku:** `claude-haiku-5-5`, `claude-haiku-4-5-20251001`

Two of the IDs carry a date suffix, `claude-opus-4-5-20251101` and `claude-haiku-4-5-20251001`, so copy them in full. Whichever model you choose, requests that send `billing_policy` need the beta header `user-profiles-billing-2026-10-01`.